A portfolio analyst asks Claude, in one request, to process a year of holdings data and build a large multi-sheet workbook along with a presentation. The call fails with this message:

```
Error: Request exceeds token limit
```

The troubleshooting guide in the Claude Skills Cookbook lists this among the common issues when working with Skills, the packages of instructions, code and resources that let Claude create documents such as Excel and PowerPoint files. It gives two remedies. One is to break large operations into smaller chunks; for the analyst, that could mean requesting the workbook and the presentation separately, or handling the year in parts. The other is to use progressive disclosure, the design in which Skills load only when needed and in stages, which the cookbook says minimizes token usage.